**Q: I'm new to BigQuery's REST API. What's the call for running some SQL synchronously, and how do I get the rest of the rows if there are lots?**

Two endpoints handle this, as listed in the bigquery-api skill of Anthropic's claude-tag-plugins repository. The synchronous query method is `jobs.query`, called as `POST /projects/{p}/queries`, where `{p}` is the project. Its body fields are `query`, `useLegacySql` (set to false), `timeoutMs`, `maxResults`, `dryRun`, `parameterMode`, `queryParameters`, `defaultDataset` (an object with `projectId` and `datasetId`) and `labels`.

To fetch results or page through them, call `jobs.getQueryResults` at `GET /projects/{p}/queries/{jobId}`. It accepts the parameters `location`, `maxResults`, `pageToken`, `startIndex` and `timeoutMs`. Both paths are relative to `https://bigquery.googleapis.com/bigquery/v2`.